A regulatory strategist notices that a rival drug is already sold in Europe for a different disease but is still in trials for the disease his company is pursuing. He worries that a competitor list will simply call it marketed.

The asset-comps skill in Anthropic's anthropics/life-sciences repository separates these cases in its Phase 1 file, `enumeration.json`. Each competitor's `stage` refers to the indication of the subject asset, the drug being analysed. It is one of Preclinical, Phase I, Phase II, Phase III, Under review, Marketed, Withdrawn or Discontinued. Three companion fields add context:

```json
"stage_region": "[region(s) where that stage holds: US, EU, China, Japan, global...]",
"stage_source_url": "[URL]",
"other_stages": "[higher stages in other indications or regions, e.g. Marketed in [indication] (EU), or none]",
```

The rival's trial phase goes in `stage`, and its European marketed status for the other disease goes in `other_stages`.